**Automatic recovery for web search decryption errors**

Three 400 errors get an automatic retry in Claude Code v2.1.282 and later: ``Invalid `encrypted_content` in `search_result` block``, ``Invalid `encrypted_index` in `text` block`` and `Failed to decrypt web search result content`. Claude Code leaves the search calls, results and citations out of what it sends and retries the request once, so the session continues without showing the error. Earlier versions kept the refused blocks, which made every later turn and `/compact` fail. On v2.1.281 or earlier, run `claude update` and resume the session.